**Rate limit of Validate Plugin Marketplace Repository**

Validate Plugin Marketplace Repository, the Plugins API endpoint with which Claude Enterprise organizations check a GitHub-hosted marketplace for claude.ai, allows 10 requests per minute per organization. That allowance is shared with the other validation endpoint, Validate Plugin Marketplace Archive. In addition, each validation request counts toward the 300 requests per minute that Plugins API `GET` requests share.